**Q: How do we buy Runway, and does our Anthropic commitment count toward it?**

Runway is available through the Claude Marketplace, where it appears as a creative AI platform powered by Claude. The listing offers a "Request to buy" option for starting a purchase. On the second question, the answer is yes if your organization has an existing Anthropic commitment: that commitment can be applied to buying Runway. The listing also invites organizations to contact the team to find the right path for their situation.